A parcel tracking assistant needs a first draft of a rule that admits a couple of sites and their subdomains. Anthropic's example URL policy for the browser toolset (beta, Python and TypeScript SDKs) is a starting point, though it isn't production grade. Its Python check reads:

```python
import re
from urllib.parse import urlsplit

ALLOWED_HOSTS = ("example.com", "iana.org")
SCHEME_PREFIX = re.compile(r"[a-z][a-z0-9+.-]*:", re.IGNORECASE)


def is_allowed(url: str) -> bool:
    if url.lower() == "about:blank":
        return True
    with_scheme = url if SCHEME_PREFIX.match(url) else f"https://{url}"
    try:
        parts = urlsplit(with_scheme.replace("\\", "/"))
    except ValueError:
        return False
    host = parts.hostname or ""
    listed = any(host == name or host.endswith(f".{name}") for name in ALLOWED_HOSTS)
    return parts.scheme in ("http", "https") and listed
```

It allows `about:blank` and adds `https://` when no scheme prefix is present. Backslashes become slashes because a browser reads `\` as `/` in a web URL. Only `http` and `https` URLs pass, and the host must equal a listed name or end with a dot plus that name. The TypeScript version parses with `URL.parse`.